**My app imports from `@modelcontextprotocol/sdk`, but I never added it to my dependencies because it came along with the Agent SDK. Is that safe to keep doing?**

No. Claude Agent SDK for TypeScript 0.3.340 deprecated its peer dependency on `@modelcontextprotocol/sdk`, which is MCP SDK v1. It announced that a 0.3.x release, 7 days or more after 0.3.340, replaces it with `@modelcontextprotocol/server` `^2.3.0`, which is MCP SDK v2.

Version 0.3.340 also deprecated exactly your pattern: importing from `@modelcontextprotocol/sdk` in an app that does not declare it. Add the package to your own dependencies now, because the release with the v2 peer removes it.